**Server-side errors on Managed Agents: which ones exist?** *Setting up alerts and I only planned for 500.*

Plan for two. Claude Managed Agents (beta) has two documented error types in the 5xx range, each named in the nested `error.type` field of the response body:

- **HTTP 500, `api_error`:** an internal server error occurred.
- **HTTP 529, `overloaded_error`:** the service is temporarily overloaded, and the right response is to retry with backoff, meaning growing waits between attempts.

An alert rule keyed to exactly 500 would miss the 529 case, so list both codes. If you report either failure to Anthropic, include the `request_id` from the error body so the request can be traced end-to-end.